An operations administrator issued a read-only pager key, and it half works: incidents load, but listing services returns a permission error. He wonders whether to call the setup finished and stay quiet about it.

The fictional run1-webshop example in anthropics/oncall-kit shows this same case recorded as a gap rather than papered over. There, a read-only pager key could read incidents but got a 403 when listing services. The example's `STACK.md`, its map of capabilities to connections, states both the consequence and the fix:

```markdown
- `pager` service listing 403s → routing tree uses Slack group handles, not
  pager escalation policies. Fix: scope the key, then regenerate this file.
```

Following that pattern, he writes down that routing uses Slack group handles for now, adds service scope to the key, and regenerates the file.